A startup's general counsel is trimming the budget for a rebrand and wonders whether a name check done with Claude lets her skip paying for the usual database searches.

It doesn't, according to the `clearance` skill in the ip-legal plugin of Anthropic's claude-for-legal repository. The skill is a first-pass trademark triage, and it states that it is no substitute for six kinds of check: a TESS search, a state-registry search, a common-law search, an international search, a watch-service check or a design-mark search. It looks for similar marks only through whatever research tools are connected, and if none is connected it says so and proceeds with the factor analysis alone. A trademark clearance opinion, the skill says, requires a full professional search together with attorney judgment on likelihood of confusion.